Late in a debugging session, a developer cannot work out why a GitHub Actions workflow in the anthropics/claude-code repository fails. Two shortcuts tempt him: granting the workflow broad access in case a missing right is the cause, and dumping every environment variable into the log to see what the job received.

The repository's CLAUDE.md, which gives guidance to Claude Code and other coding agents working there, speaks against both. It says: "Keep each workflow's `permissions:` block minimal, and never print tokens or environment variables in workflow logs." The first half applies to every workflow's `permissions:` block, so he leaves it narrow instead of widening it on a guess. The second half is stated as "never", and it names environment variables as well as tokens, so he drops the idea of printing them and looks for the fault another way.